A graduate student is comparing how open-source projects write their community rules, and she records for each one whether the text was written from scratch or based on an earlier document. The Anthropic SDK for Rust, the library that provides access to the Claude API from Rust applications, is next on her list.

The file `CODE_OF_CONDUCT.md` in the anthropics/anthropic-sdk-rust repository states its own origin under the heading Attribution: "This Code of Conduct is adapted from the Contributor Covenant, version 2.1."

She notes two details. The base document is the Contributor Covenant, and the version is 2.1. The word used is "adapted," so when she quotes the rules for this project she takes them from the repository's own file, which covers the project's commitment, expected behavior, unacceptable behavior, scope, reporting, and enforcement.